**Claude in Microsoft Foundry: fast mode for Opus 5.5**

Claude in Microsoft Foundry gained fast mode for Claude Opus 5.5 when the feature left research preview for that model. Anthropic's announcement attaches a condition: the availability is for deployments hosted on Azure. The same changelog entry said that users no longer need to request access to use fast mode with Opus 5.5, and that the Start, Build, and Scale usage tiers each get a default fast mode rate limit for it.